`orgPluginSettings` is a managed-configuration key in Claude Desktop on 3P, labeled "Organization plugin settings" in the app. It takes an array of objects and locks tool permissions on the MCP (Model Context Protocol) servers that plugins provide. The key has been available since version 1.8089.0. Every device should be updated before an administrator relies on it, because an older version of the app ignores the list entirely and enforces no locks.